A surfboard shaper wants a Python helper that checks foam and resin stock, considers what it found, and then checks the supplier. On the Claude API, this is adaptive thinking (Claude reasons when a step calls for it) combined with tool use, and it needs three pieces.

First, each request carries both `thinking` and `tools`:

```python
response = client.messages.create(
    model="claude-opus-5-6",
    max_tokens=16000,
    thinking={"type": "adaptive", "display": "summarized"},
    tools=[get_record],
    messages=messages,
)
messages.append({"role": "assistant", "content": response.content})
```

Here `get_record` is the definition of the lookup tool. Second, a loop runs every tool call in the response and returns its result, repeating while `response.stop_reason` is `"tool_use"`. Third, the `messages` history stores each assistant response whole, as the last line does, so the thinking blocks go back unchanged. Edited or rebuilt thinking blocks bring a 400 error.